**Is there one place with all Claude API prices, including batch and caching?**

*I'm building a cost spreadsheet. I have Claude Sonnet 5.5 at $2 input and $10 output per million tokens, and I was going to apply one flat cache-read percentage to every model. Where can I double-check?*

Use the Claude Platform Pricing page, which has the full price list, batch discounts and prompt caching rates included: https://platform.claude.com/docs/en/about-claude/pricing

Drop the flat percentage, because the price of a cache read differs by model. On Claude Sonnet 5.5 it is 5% of the base input price, or $0.10 per million tokens, while on Claude Fable 5.2 it is 2.5%. Batch API requests are 50% off. Take each model's caching rate from the Pricing page row by row.